**A developer asks:** I need to request access from our Anthropic org admin to wire up SPIFFE auth. What exactly should I ask for?

**Answer:** Ask for permission to create service accounts, federation issuers and federation rules in the Claude Console for your Anthropic organization. These are the three concepts behind Workload Identity Federation (WIF), and setup requires that you can create all of them, so rights to only one or two fall short. In a SPIFFE setup, the federation issuer represents your trust domain's token issuer, registered by discovery URL or by JWKS. The federation rule matches the SPIFFE ID of the workload that calls the Claude API. Get familiar with all three concepts before starting.